A cluster operator manages GPU nodes that have no internet connection. A research team asks whether their binder design jobs can run there, or whether the programs will try to download things partway through.

According to the Binder Gauntlet guide in Anthropic's `anthropics/life-sciences` repository, a run needs no network access from the tools. That depends on preparation: the target files and the model weights are fetched in advance. On a cluster, the weights are baked into the container image that the jobs use.

The statement covers the design and prediction tools, not the whole setup. The Claude Code session that manages the run still sends what it reads to the model service, so the run as a whole is not offline.